`ev.outcome_id` and `ev.result` are the attributes a Python SDK client reads from each entry of `session.outcome_evaluations` in Claude Managed Agents (beta). They identify an outcome, meaning a rubric-graded goal, and give its grading result. The session is fetched with `client.beta.sessions.retrieve`, so no event stream is involved:

```python
session = client.beta.sessions.retrieve(session.id)
for ev in session.outcome_evaluations:
    print(f"{ev.outcome_id}: {ev.result}")  # outc_01a...: satisfied
```

The SDK sets the `managed-agents-2026-04-01` beta header on this call automatically.